An independent financial planner has written meeting checklists for years and worries that handing one to a software project would mean giving up ownership of it. He reads the Individual Contributor License Agreement (CLA) v2.2 in Anthropic's Claude for Financial Advisors repository to see how it treats this. The agreement works by license. The Contributor grants a license to Anthropic and to recipients of software distributed by Anthropic, and apart from that license, the text says, "You reserve all right, title, and interest in and to Your Contributions." Under these terms, the planner would keep his rights in the checklist while Anthropic and those recipients would hold the licensed rights. He also sees in the README that the project is a reference implementation and is not accepting contributions.